**Finding your real limits instead of guessing**

An engineer runs a nightly job that writes descriptions for a furniture catalog. The job's pacing comes from numbers someone typed into a config file months ago, and nobody knows whether they are still right. The job uses Claude Models on Google Cloud (Anthropic managed), the Claude API run by Anthropic and reached through a Google Cloud project.

The organization's rate limits are available in two places. A person can open the Claude Console and go to `platform.claude.com/spending/rate-limits`. A program can read them with the Rate Limits API, which suits a job that should pace itself from current values.

The badge on the Console page can mislead. It shows **Custom tier** for every organization on Claude Models on Google Cloud (Anthropic managed), whatever its actual usage tier. The engineer can't tell from the badge which tier the organization is on.